**Local MCP servers in a Claude plugin**

A local MCP server is an MCP server that the Claude app starts as a command, as opposed to a remote one reached by URL. When a plugin includes a local server, Claude Code loads it. Cowork loads it too, but only in sessions that run on the person's computer. Chat ignores a plugin's local MCP server, so its tools are not available in a chat conversation.